A concert-finder app has Claude look up venue pages online. Its developer wants fresh copies instead of cached ones, so he swaps in a newer version of the page-reading tool, and the Azure-hosted deployment answers `400 Bad Request`.

In Claude in Microsoft Foundry, deployments hosted on Azure support only the basic versions of the two web tools:

- web search: `web_search_20250305`
- web fetch: `web_fetch_20250910`

Cache bypass, dynamic filtering, and response inclusion are therefore unavailable on them, and the error for later versions is by design.

He has two choices. He can return to the basic versions and stay on Azure hosting. Or he can create a deployment hosted on Anthropic, where later versions are available, and pass its name in the `model` parameter. If the new deployment is in the same Foundry resource, the endpoint URL and authentication stay the same.